Some of what an agent is equipped with on Claude Platform is local to its computer, and some is remote. The local part is a set of directories in the file system of the agent's virtual machine, where Bash, Python and Node.js are available. The remote part is reached by connecting to MCP servers elsewhere on the internet. In the Agent Skills architecture, these are the equipped Skills and the equipped MCP servers respectively, and the agent configuration lists both together with the core system prompt.